A developer building a meeting-room kiosk has already linked her video library, but the link step still stops with a list of missing symbols that seem to belong to a separate toolkit.

In a Zoom Video SDK for Linux build, this matches the linker error that the Zoom plugin's "Common Build Errors" guide calls "Missing Qt symbols". The plugin's solution is to link the Qt5 libraries alongside the SDK in the same `target_link_libraries` call:

```cmake
target_link_libraries(${PROJECT_NAME}
    videosdk
    Qt5Core Qt5Gui Qt5Network Qt5Qml Qt5Quick
)
```

Five Qt5 libraries appear in the fix: `Qt5Core`, `Qt5Gui`, `Qt5Network`, `Qt5Qml` and `Qt5Quick`. The SDK's own library, `videosdk`, stays in the list, ahead of them. The Zoom plugin that gives this advice is a partner-built Claude plugin found in Anthropic's knowledge-work-plugins GitHub repository.